Claude Approvals is an agent in Claude Ship, Anthropic's pull request product for GitHub repositories, and entered public beta with the announcement of November 23, 2026. It applies an approval policy that a team writes as a file in the repository. According to Anthropic, the agent is designed to approve only the changes that this policy allows.